**Why is the system prompt argument in the Anthropic Ruby gem spelled with an underscore at the end?**

In the Anthropic Ruby SDK for the Claude API, the system prompt parameter of `client.messages.create` is `system_:`. The trailing underscore is deliberate: it avoids shadowing Ruby's built-in `Kernel#system` method. The parameter takes an array of text blocks. You can write those blocks as plain Ruby hashes, because the SDK accepts them through its `OrHash` type alias.

```ruby
message = client.messages.create(
  model: :"claude-opus-5-6",
  max_tokens: 16000,
  system_: [
    { type: "text", text: "You answer questions about geography." }
  ],
  messages: [{ role: "user", content: "What is the capital of France?" }]
)
```

Here the single hash with `type: "text"` is the whole system prompt.